**Q: What can I put in the `material` field of the secrets file for Claude Code's self-hosted Agent Proxy? Can I just paste the token in?**

Don't paste it in. The secrets file is the YAML file whose entries back secret references (`secret:<id>` credentials saved on claude.ai), and each entry's `material` field names where the proxy reads the value:

- `file:<path>`
- `env:<NAME>`
- `aws-secretsmanager:<arn-or-name>`, on AWS
- `gcp-secretmanager:projects/<project>/secrets/<secret>/versions/<version>`, on Google Cloud

Avoid `inline:`, because it puts the secret value in the secrets file itself. This entry reads an API token from a separate file:

```yaml
example-api-token:
  material: file:/etc/agent-proxy/secrets/example-api-token
  allowed_hosts: [api.example.com]
```